# Design note: a pre-commit check for Managed Agents definitions

Our team keeps Claude Managed Agents definitions in the repository, and a deploy step passes each one to `agents.create()`. An agent is the persisted, versioned object that holds a model, prompt, tools, MCP servers and skills. We want a script that flags a definition outside the platform's limits before it reaches the API.

**Required fields.** The check fails if `name` or `model` is missing. `name` must be 1 to 256 characters long. `model` has two valid shapes: a bare Claude model ID string such as `"claude-opus-5-6"`, or an object that takes `id`, `speed`, `effort` and `inference_geo`. The script has to accept both.

**Optional fields.** Everything below may be absent, so the script tests a limit only when the field is present.

| Field | Limit to enforce |
|---|---|
| `system` (the prompt that defines behavior) | 100K characters |
| `description` | 2048 characters |
| `metadata` | 16 pairs; keys of 64 characters or fewer, values of 512 or fewer |
| `tools` | 256 entries |
| `mcp_servers` | 20 servers, each with a unique name |
| `skills` | 500 |

**Counting tools.** The `tools` array mixes three kinds under a single maximum: Anthropic's pre-built Claude Agent tools (`agent_toolset_20260401`), MCP tools (`mcp_toolset`), and custom tools that run on the client side. The script therefore measures the length of the array as a whole.

**Duplicate server names.** MCP servers connect standardized third-party capabilities such as GitHub or Asana. Merging definition fragments from two teams could produce two servers with the same name, so uniqueness is tested after the merge.

**Skills.** These supply customized best-practices context with progressive disclosure. The script checks only their count.